Claude in Chrome, which lets Claude read, click and navigate websites in the Chrome browser, asks before it takes a sensitive action. This is the default behavior. Each request is put to the user individually, and the user can approve it or deny it. On sensitive sites, users should review the proposed actions before approving them and narrow what Claude is able to act on.